A new hire at a tide-forecast app for sailors inherits the ticket to keep Claude safety data in the company's own Google Cloud bucket. He holds `roles/storage.admin` and `roles/cloudkms.admin` and wonders whether that is enough.

It isn't. Customer-owned storage, part of Enterprise Frontier Safeguards (beta), stores a workspace's Sealed Safety Data in Google Cloud Storage, and setting it up takes either Project Owner on the project or this complete set:

- `roles/storage.admin`
- `roles/cloudkms.admin`
- `roles/iam.roleAdmin`
- `roles/serviceusage.serviceUsageAdmin`

He is two roles short. He also needs Terraform 1.9 or later and the Google Cloud CLI installed. Finally, the project he picks must be one where no automation removes custom roles, grants, or buckets. Changing organization policies is a separate matter that takes `roles/orgpolicy.policyAdmin` on the Google Cloud organization.